Tomás connects several outside services to Claude on his workstation. When he tests a scheduled code review agent there, tool definitions for those services ride along in every request, even though the reviewer needs none of them.

Those connections are MCP servers. In the Claude Agent SDK, MCP servers configured on the machine or the account attach to a session unless told otherwise, and their tool definitions enter every request. The fix is `strict_mcp_config=True`, which limits the session to the MCP servers that the options themselves declare.

```python
options = ClaudeAgentOptions(
    tools=["Read", "Glob", "Grep"],
    strict_mcp_config=True,
)
```

This Python configuration declares no MCP servers, so none attach. The Claude Cookbook scheduled repository reviewer uses the same setting as one of its safeguards for running an agent unattended.